`scripts/analyze_form.py` is a utility script in Anthropic's example `pdf/` Agent Skill, and Claude runs it rather than loading it. Its neighbors in `scripts/` are `fill_form.py`, a form filling script, and `validate.py`, a validation script. The Markdown files are treated differently. `SKILL.md`, the main instructions, is loaded when the Skill is triggered, while the form-filling guide `FORMS.md`, the API reference `reference.md` and the usage examples in `examples.md` are loaded as needed.

```text
pdf/
  SKILL.md
  FORMS.md
  reference.md
  examples.md
  scripts/
    analyze_form.py
    fill_form.py
    validate.py
```